# Decision guide: leave Claude Desktop updates on, or hold them?

With `sshHostProgramsPreinstalled` on, Claude Desktop relies on copies of its remote server and Claude Code that an administrator installed on each SSH host. Devices and hosts can then drift apart in version. Settle the update question before setting the key: first confirm that the device's Claude Desktop version supports the key, because a version that doesn't know it can switch off other settings, then choose between the two paths below, and then install the programs for the device's version.

## Leave updates on when all of these are true

* Devices run Claude Desktop 19.39161.1 or later.
* You can install each release's two programs on every host soon after the release appears.
* You will install every release. A few skipped releases can add up and leave a host's Claude Code too far behind the device's own.
* You keep old versions beside the new ones, for devices that haven't updated yet.

The cost is a window in which devices are ahead of hosts. Until the new programs are installed, a host can be missing fixes that devices already carry, including security fixes. A release with an urgent fix can also stop accepting older copies, so install that release's programs immediately.

## Hold updates when either is true

* Hosts must run the same versions as devices.
* Devices run a version earlier than 19.39161.1.

Holding is the way to control the order of events, because a release's programs can't be installed before the release exists. A device that updates before a host has programs the new release accepts is unable to connect to that host or reach work already running there. The hold is set with `disableAutoUpdates`, and it stops security fixes too until you distribute new releases yourself.